**Q: Claude in Chrome keeps asking before it visits sites I use every day. Is that unavoidable?**

It isn't fixed behavior. Whether the Claude in Chrome extension asks for permission before visiting new sites depends on your permission mode. For websites that you trust, you can grant site-level permissions, which let Claude work on those specific domains without repeated approvals. If you run meeting prep regularly, for example, you could grant permission for the calendar and email sites that Claude moves between. A site-level permission covers only the domains you granted it for, and your permission mode still determines whether Claude asks before visiting other new sites.